**Q: New to this. I created a message batch, retrieved it in Python, and `results_url` is `None`. So is `ended_at`. Did I break something?**

Look at `processing_status` first. If it says `'in_progress'`, those empty values are expected. In the Claude Cookbook's October 8, 2024 tutorial on the Message Batches API, every poll of `client.beta.messages.batches.retrieve()` (Anthropic Python SDK, beta namespace) showed `results_url=None` and `ended_at=None` while the batch was still in progress. Both fields were filled in once the status became `'ended'`: `ended_at` held the finish time and `results_url` held the address of the results. Keep polling until the status is `'ended'`, as the tutorial does every 5 seconds, and read the results then.